Every deal cycle, the head of an analyst team at a regional bank watches the same three chores consume his staff's evenings: building financial models, tidying their formatting and turning the results into slides. He wonders how bigger firms are shortening that work.

One stated aim of Anthropic's webinar "How to transform work with Claude for Excel and Claude for PowerPoint" matches his question closely. Viewers watch how teams at leading financial firms are using Claude to compress analyst-grade modeling, formatting and presentation work, the same three kinds of work on his list.

The accounts come from customers themselves. Anthropic says viewers hear directly from them about delivering analyst-grade outputs with greater speed, precision and quality than ever before. The featured speakers are Endri Mani of RBC Capital Markets and Mikkel Krenchel of D.E. Shaw. Because the webinar is on demand, he can watch it between deadlines.